Simulator tool actions taken in Claude Desktop leave a record in Claude Code's OpenTelemetry event data, so a security team can write a detection rule for them. Such a rule reads the attributes `sdk_host.action`, `sdk_host.device_id`, `sdk_host.url`, and `sdk_host.success`. The event that carries these four attributes is named `host.mobile_simulator.action`.